**Q: No asyncio anywhere in my project. I read `r.content` and `r.text` off `.with_raw_response` results. I figured the `anthropic` 1.x raw-response change only bites async people?**

It reaches synchronous code too. With the `anthropic` Python SDK 1.x, a sync client's `.with_raw_response` returns `APIResponse`, where the body accessors `.text` and `.content` are now methods. You have two renames to make: `r.text` becomes `r.text()`, and `r.content` becomes `r.read()`. The second one changes its name, so adding parentheses to `.content` is not the fix.

```python
r = client.messages.with_raw_response.create(...)
body_text = r.text()   # 0.x: r.text
body = r.read()        # 0.x: r.content
message = r.parse()    # same as 0.x
```

Synchronous `r.parse()` stays exactly as it was.